**When a hand-made policy change is caught**

A change made directly at the NVIDIA OpenShell gateway applies immediately and unproved, and it is first checked at the session's next work item. If the change was an approval through `openshell rule approve`, `grow` logs it as a grant with `approved_by: gateway`. If it came from `openshell policy update`, there was no proposal and there is no record. In openshell-policy, the Claude Managed Agents reference in claude-quickstarts, the later check examines the entire policy regardless of its origin, and it is done by `verify-sandbox`.